After law school in the Midwest, Priya is moving to Sacramento for her first job. Her friends have offered her their study outlines, and she wonders whether her licensing test has the same parts as theirs.

The `bar-prep-questions` skill in the Law Student plugin of Anthropic's claude-for-legal repository places California among the states that do not use the Uniform Bar Exam (UBE). As the skill describes it, California runs its own exam with three elements: the GBX, essays on California-specific subjects, and a Performance Test. The California-specific subjects it names are Community Property, California Civil Procedure and Evidence distinctions, and California Professional Responsibility.

Outlines written for a pure UBE jurisdiction are aimed at an exam that tests no state-specific content, so Priya needs to add those subjects. The skill also tells students to verify their exam format and subject list against the NCBE's current outline at https://www.ncbex.org/.